**One action at a time, or none at all**

Jun builds a warehouse assistant in which Claude can call tools, meaning functions in his Python code, to check stock and reserve items. He has two wishes. Tool calls should not be made in parallel, and on the closing summary turn Claude should just write text. So far he has tried to enforce both with prompt wording.

The Anthropic Python SDK added a separate capability for each wish. Support for disabling parallel tool use arrived in version 0.35.0 (2024-10-04), and it addresses the first. Support for disabling tool calls arrived in version 0.49.0 (2025-02-28), and it addresses the summary turn.

Jun's project is on 0.42.0, so it already includes the parallel control. To turn tool calls off for the summary, he needs at least 0.49.0.